**Questions from a developer adopting the Anthropic TypeScript SDK**

*Do I have to write my own types for Claude API requests?*
No. After `npm install @anthropic-ai/sdk`, definitions for all request parameters and response fields are available, on TypeScript 5.0 or later. The library can also be used from plain JavaScript.

```typescript
const client = new Anthropic();

const params: Anthropic.MessageCreateParams = {
  max_tokens: 1024,
  messages: [{ role: "user", content: "Hello, Claude" }],
  model: "claude-opus-5-6"
};
const message: Anthropic.Message = await client.messages.create(params);
```

*How do I find out what a parameter means without leaving my editor?*
Hover over it. Methods, request parameters and response fields are documented in docstrings, which most modern editors display on hover.

*Where do the token counts for that call appear?*
They are on the response itself. `message.usage` holds the exact usage for the request, in an object such as `{ input_tokens: 25, output_tokens: 13 }`.

*Can I stop a streamed response partway through?*
Yes, in two ways. A stream created with `stream: true` is consumed by a `for await` loop, and leaving that loop with `break` cancels it. Calling `stream.controller.abort()` cancels it too.

```typescript
const stream = await client.messages.create({
  max_tokens: 1024,
  messages: [{ role: "user", content: "Hello, Claude" }],
  model: "claude-opus-5-6",
  stream: true
});
for await (const messageStreamEvent of stream) {
  console.log(messageStreamEvent.type);
  break; // cancels after the first event
}
```